**Q: I'm new to this and don't want to get halfway through setup and hit a wall. What should be in place before I set up Claude Approvals on GitHub?**

Check three things for Claude Approvals, the pull request check that reports who still has to approve. First, your Claude organization has to qualify, and it needs usage credits to pay for the model runs that a policy starts. Second, the Claude GitHub App must be installed on the repository and linked to that Claude organization. Third, you need permission to merge into the default branch, which is where the policy file `.claude/approvals.yml` has to land.

Going further adds more requirements. Making the check required takes admin access on GitHub, plus a paid GitHub plan for a private repository, and enforcing either starter policy takes two people with write access.